A parking-payments startup on Claude Platform on AWS is writing two jobs. A bootstrap script should switch on activity recording for the organization, and a nightly collector should read the recorded events. The engineer gave both the same single IAM permission.

The two jobs need different actions. To enable the Compliance API from code, the bootstrap script calls Update Compliance Settings with AWS credentials, and its IAM principal needs `UpdateComplianceSettings` on `Resource: "*"`. The same action is required when someone uses the **Compliance API** toggle in the Claude Console instead.

The collector reads the Activity Feed, the Compliance API's stream of organization events, also with AWS credentials. Its calling principal needs `ListComplianceActivities`. Organizations on Claude Platform on AWS create neither a Compliance Access Key nor an Admin API key during this setup.